**Q: Our SSH client on Windows is installed under each user's local app data folder. Can Claude Desktop use it in a third-party (3P) deployment?**

It can, under conditions and with a security risk. Claude Desktop v4.4212.0 (2026-10-29) changed the 3P beta setting `sshClientPath` on Windows to accept a path starting with `%LOCALAPPDATA%\`. All of these must hold: machine-wide policy (HKLM) sets the path, it is used with `sshTransport: system-openssh`, and Claude does not run as administrator.

The risk is that whoever replaces a program in that location can see SSH passwords and can get around `sshHostAllowlist`. Consider who is able to replace programs there before you point `sshClientPath` at it.